Every time Ingrid's platform team tightens a rule, she posts a chat message asking engineers to quit and reopen Claude Code. Many leave sessions running all day and never see the update. Her rules come from a policy helper, an executable that computes Claude Code's managed settings.

The managed setting `policyHelper.refreshIntervalMs` removes the need for those messages. With it set, Claude Code re-runs the helper in the background on an interval, so policy changes reach sessions that are already open. If the refresh succeeds, its output takes the place of the previous managed settings and nobody restarts anything. If it fails, Claude Code keeps the policy it already has, and `/status` shows the failing refresh with its reason until one succeeds.

Ingrid sets the field, in milliseconds, beside `path` in the `policyHelper` object. It accepts `0` to disable refresh, or at least `60000`.